"Taste alignment" is a term coined by Yusuke Kaji, General Manager of AI for Business at Rakuten. It describes a model's judgment on ambiguous calls lining up with his team's judgment. In Anthropic's July 2026 article about Rakuten, Kaji said taste alignment was smoother with Claude Fable 5 than with any previous Anthropic model or any other model Rakuten had used.